A restaurant reservation platform gives its agent two tools of its own making, one to hold a table and one to release it. The developer's dashboard has a column for the permission result of each call, and for these two tools the column stays empty.

In Claude Managed Agents on Amazon Bedrock (beta), calls to such custom tools appear as `agent.custom_tool_use` events. These events have no `evaluated_permission` field unless a `permission_policy` is set on at least one custom tool. The reservation agent set none, which explains the blank column.

To fix it, set a `permission_policy` on at least one of the two tools. In Java and PHP, the fields are `permissionPolicy` and `evaluatedPermission`. In C# and Go, they are `PermissionPolicy` and `EvaluatedPermission`.